For better prompt caching, Claude Code 2.1.73 made output style fixed at the moment a session starts. Users looking to set their output style were directed to the `/config` command from that release onward. The command that `/config` took over from, and that version 2.1.73 marked as deprecated, is `/output-style`.